The `post-session` hook in Claude Code self-hosted environments (public beta on Team and Enterprise plans) runs on the runner host after the Claude Code child exits and before the workspace is torn down. One use is a rescue branch. The script splits the colon-separated `$CLAUDE_RUNNER_WORKSPACE_PATHS`, stages everything, skips trees with nothing to save, commits, and pushes to `rescue/<session ID>`. It exits non-zero after any failed step, which makes the runner log the failure.

```bash
#!/usr/bin/env bash
set -u
export GIT_ALLOW_PROTOCOL=${GIT_ALLOW_PROTOCOL:-https:http:ssh}
IFS=':'
rc=0
g() { git -c core.fsmonitor=false -c core.hooksPath=/dev/null \
        -c commit.gpgsign=false "$@"; }
for ws in $CLAUDE_RUNNER_WORKSPACE_PATHS; do
  cd "$ws" || { rc=1; continue; }
  g add -A || rc=1
  g diff-index --cached --quiet HEAD && continue
  g commit -q -m "runner snapshot: $CLAUDE_RUNNER_SESSION_ID ($CLAUDE_RUNNER_EXIT_REASON)" || { rc=1; continue; }
  g push -q origin "HEAD:refs/heads/rescue/$CLAUDE_RUNNER_SESSION_ID" || rc=1
done
exit "$rc"
```